**Reaching a long document without sending all of it**

Placing an entire long document in a Claude API prompt makes the model process every token, even when the task depends on a few pages or fields. A narrower route keeps the unneeded material outside the context. To build one, give Claude a tool that hands back just the pages or fields the task requires. The tradeoff is a possible extra call or added tokens further along, which an eval on real tasks can weigh against the smaller prompt.